A department chair has little time and wants the essentials of a colleague's proposed trial in one view. In a protocol built on the NIH/FDA clinical trial protocol template, which Anthropic's clinical-trial-protocol skill bundles in the anthropics/healthcare repository, he turns to Section 1.1, the Synopsis.

The Synopsis is a table with ten fields: Title, Study Description, Objectives, Endpoints, Study Population, Phase, Description of Sites/Facilities Enrolling Participants, Description of Study Intervention, Study Duration and Participant Duration. Each field sits beside its description, so he can find who will be studied, what they will receive and how long it will take.

His colleague fills in the table by replacing placeholders in angle brackets, such as <Full title>, and deleting the italic instructions. No text goes directly under the parent heading, 1 Protocol Summary, because its content belongs in the subheadings.